A build engineer preparing a language port needs to learn which files depend on which, track what remains untranslated, and check that any helper tooling behaves before she trusts it.

Anthropic's Claude Code Migration Kit ships that tooling in `scripts/`: dependency mappers for Python, JS/TS and C headers, plus a queue runner, a manifest builder and a build daemon.

The manifest builder, `scripts/make_manifest.py`, generates `migration/manifest.tsv` from the dependency map's order. The queue runner, `scripts/queue_runner.mjs`, treats every manifest entry with no output file on disk yet as queued work. The build daemon, `scripts/build_daemon.sh`, is started once by a human and reruns the build when the tree changes.

For checking the tools, the kit's `fixtures/` directory holds test trees and expected outputs for every script, so she can compare what a script produces with what it should produce.